# Troubleshooting: Microsoft 365 is connected, but Claude isn't in Word or PowerPoint

**Symptom.** You set up the Microsoft 365 connector and expected to work with Claude inside Word, Excel, PowerPoint, or Outlook. Instead, your Microsoft data is available in a Claude chat.

**Cause.** Two offerings have similar names and work in opposite directions.

| | Microsoft 365 connector | Claude for M365 |
|---|---|---|
| What it does | Brings Microsoft 365 data to Claude | Puts Claude in the Office apps |
| Where you work | A Claude chat | Word, Excel, PowerPoint, Outlook |
| Typical request | "Read my Outlook mail and OneDrive files" | "Turn this document into a slide deck" |

A connector is a feature that gives Claude access to your tools and data. This one makes Outlook mail, OneDrive files and other Microsoft 365 data usable in chat, not in the Office apps.

**Fix.** Set up Claude for M365 if you want to draft decks, docs, and email inside the Office apps themselves. Its answers are based on your organization's documents. Keep using the connector for questions about your mail and files that you prefer to ask in chat.

**Related question: does my plan allow connectors?** The Connectors Directory is available on all Claude plans, Free included. A Free plan can add one custom connector as well.